In a debate-practice app, Claude rebuts a student's argument on the spot, and pauses spoil the exercise. Paying users get Claude Opus 5.5, while an older plan still runs on Claude Opus 4.8. The developer wants quicker replies on both and is unsure what each model requires.

Fast mode applies, under different conditions per model. On October 15, 2026, fast mode left research preview for Claude Opus 5.5. Access no longer had to be requested, and requests no longer required the `fast-mode-2026-02-01` beta header. Requests that still send the header keep working.

Fast mode for Claude Opus 4.8 and Claude Opus 5 remained in research preview. Fast mode requests to those two models still had to carry `fast-mode-2026-02-01`, so the developer keeps the header on the older plan and may drop it for Claude Opus 5.5.